`svc/cma-server` on port 8400 is the port-forward target for running a session against a new Kubernetes install of self-hosted Claude Managed Agents. Keep the forward open in one terminal:

```bash
kubectl -n cma-server port-forward --address 127.0.0.1 svc/cma-server 8400:8400
```

In another terminal, run `export ANTHROPIC_BASE_URL=http://127.0.0.1:8400`, with `127.0.0.1` and not `localhost`. The forward fails if some other program already holds the port. Free the port and rerun the command before going further, because that program could read the keys you send.